**Getting `invalid_scope`. Request asks for `org:billing_attribution billing:attribution`, both enabled on the app. Cause?**

The combination itself is refused. In Linked billing (beta) on Claude Platform, the deprecated scope `org:billing_attribution` has to be the only scope in a pushed authorization request. Pair it with `billing:attribution` or with `offline_access` and the request gets `invalid_scope`.

Either send the deprecated scope by itself:

```
org:billing_attribution
```

or leave it out and ask for the scopes that give the customer their own tokens, with **Offline access** on and a default workspace set:

```
billing:attribution offline_access
```

If a valid request still fails, note that `auth.claude.com` also returns `invalid_scope` for a scope the app lacks. It refuses requests sent within a few minutes after a scope change too, so wait and resend.